Mechanics on a car repair forum paste links to service bulletins and expect the forum's assistant to read them. It runs on Google Cloud Vertex AI, also called "Claude Models on Google Cloud (Google managed)".

Opening a link is a job for the web fetch tool, which Vertex AI lacks. Of Claude's server-side tools, it offers only tool search and the basic `web_search_20250305` web search, without the `_20260209` dynamic filtering. The assistant can therefore search the web, but the link-reading requests belong on the first-party Claude API, or the forum's own code can download each page.

Vertex AI is also missing code execution, the advisor tool, Agent Skills (Messages API), programmatic tool calling, the MCP connector, Managed Agents, self-hosted sandboxes, message threads, `inference_geo`, OpenTelemetry API spans, Message Batches, the Files API and the Models API.